Claude Mythos Preview was not open to everyone when Anthropic announced it on April 7, 2026: access was invitation-only. It was made available as a gated research preview, with defensive cybersecurity work as its purpose, and it formed part of Project Glasswing.